**I can't find a `create` method for project tag keys in the Anthropic Rust SDK. Am I looking in the wrong place?**

You are probably in the right place, but that resource only reads. The beta resource `client.beta().organization().apps().project_tag_keys()` offers two methods, both sent as `GET` requests, and has no `create`, `update` or `delete`.

To fetch one key, call `retrieve(ProjectTagKeyRetrieveParams)`, which requests `GET /v1/organizations/apps/project_tag_keys/{project_tag_key_id}` and returns a `BetaProjectTagKey`. To see the keys as a page, call `list(ProjectTagKeyListParams)`, which requests `GET /v1/organizations/apps/project_tag_keys` and returns `Page<BetaProjectTagKey>`. A `create` method does exist one level down, on `project_tag_keys().values()`, but it creates a value for a key.